**Since searches can cover the entire email history, I figured the agent in Anthropic's email-agent demo is told to print every match it finds. Have I got that right?**

It is told the opposite. The output formatting guidelines in email-agent/agent/CLAUDE.MD, part of the anthropics/claude-agent-sdk-demos repository, instruct the agent to limit output to reasonable amounts, which the file puts at 20-50 emails. The same guidelines cover how those results should look. The agent is to use markdown formatting for readability and to put important information, such as subjects and senders, in bold. It is also told to include relevant metadata with the results, with date, sender and attachments given as the examples.